# Design note: Claude Code on third-party providers and with telemetry off

Several changes in Claude Code 2.1.359 (January 5, 2027) applied only to certain setups: Amazon Bedrock, Vertex, Foundry, or sessions with telemetry off. This note records each one with its condition.

**Interrupting a long command.** On Bedrock, Vertex and Foundry, and with telemetry off, a message sent during a long shell command began moving the command to the background so that Claude reads the message sooner. A related change carried no such condition: a message sent before Claude starts thinking or replying restarts the turn, and the two messages receive one answer.

**Flagged messages.** On third-party providers and with telemetry off, Claude Code began asking once whether to switch models when a message is flagged. A team that does not want the question can set `switchModelsOnFlag` to skip it.

**Accounts.** With telemetry or feature flags off, a terminal session began asking before it continues on another account. Setting `CLAUDE_CODE_DISABLE_ACCOUNT_DIALOG=1` removes that prompt. The `claude -p` form behaved differently: it stopped before continuing another account's session unless `--allow-account-switch` was passed.

**Hook regions.** This change was specific to Amazon Bedrock. Prompt and agent hooks were held to the regions of a managed `availableModels` list when `availableModelsMatch` is `"exact"`.

| Change | Applies to |
|---|---|
| Long command moves to the background | Bedrock, Vertex, Foundry, telemetry off |
| Model switch question | Third-party providers, telemetry off |
| Account checks | Telemetry or feature flags off |
| Hook regions | Bedrock, with `"exact"` matching |